An equity analyst keeps two annual reports open side by side. Each time her manager asks a comparison question, she searches one report, writes the number down, searches the other, and stitches the answer together by hand. She wants a program that handles a question whose answer is spread over several files.

LlamaIndex's `SubQuestionQueryEngine` fits this need. It takes a complex query that extends over multiple documents, breaks it down into simpler sub-questions, and generates the answer from them. The Claude Cookbook recipe titled "SubQuestionQueryEngine", published March 1, 2024, shows it in a Python notebook with Claude Opus 5.5 (`claude-opus-5-5`) as the LLM. The recipe builds one query engine per document, wraps each engine as a named tool, and hands the list of tools to `SubQuestionQueryEngine`, which she can then ask her comparison questions directly.